**I typed `ant list models` and expected it to work, verb first. Is that backwards?**

It is. The Anthropic CLI puts the resource first and the action second:

```
ant <resource>[:<subresource>] <action> [flags]
```

The command you want is `ant models list`. A subresource, when there is one, attaches to its resource with a colon and no space. In `ant beta:sessions:events list --session-id session_01...`, `events` is the subresource of the beta `sessions` resource, `list` is the action, and the flags come last.

Two help forms remove the guesswork. `ant --help` lists the available resources, and appending `--help` to a subcommand, as in `ant models list --help`, shows that subcommand's flags.